A surveying company is building an assistant that helps field crews sort through project folders. Those folders hold odd formats exported by measuring equipment, and the developer has started writing a converter that turns everything into plain text first, assuming an agent accepts only a short list of extensions.

That converter is not a precondition. Claude Managed Agents, a beta feature, gives each session a sandbox where uploaded files can be mounted, and the agent can work with any file type there. Source code, data files, documents, archives and binaries are named as examples, not as an allowlist.

On the Claude API, the developer uploads the equipment file through the Files API and lists it in the session's `resources` array as an entry with `"type": "file"` and its `file_id`. On Amazon Bedrock, sessions receive files without the Files API.